**Skills and the system prompt in commerce agents**

Instructions for an agent can sit in the system prompt or in skills, which are loaded on demand. Claude for commerce, an open-source blueprint containing a shopping agent and a merchant agent, divides the shopping agent's instructions by how often they are needed.

Rules that matter on most turns go in the system prompt. Grounding, cart and checkout semantics, and presentation are the examples. Grounding illustrates the category well: whatever the customer is doing, the shopping agent names products, prices, availability, and store terms only from tool results in the conversation. On the cart side, writes accept a product ID only if a catalog or order tool returned it during that session.

Five on-demand skills cover the shopping agent's more specific jobs:

- Search and discovery
- Purchase research
- Planning toward a goal
- Customer care
- Memory and personalization

The agent's abilities follow similar lines. It searches the catalog, compares finalists, and converts a described need into a shortlist with a recommendation. It assembles a coordinated set of items for a goal such as an event, a trip, or a room, within a budget. Questions about orders, deliveries, returns, and policies are answered from the store's own order and policy systems. When a customer asks it to remember something, it applies that in later sessions. It also fills the cart and hands off to the store's checkout.

The merchant agent, which supports the people running the store, has five skills too: performance insights, inventory and operations, catalog and listings, pricing and promotions, and marketing campaigns. It does not share the shopping agent's connection to your systems. Its own backend interface reaches analytics, catalog, inventory, pricing, and campaign systems.